Step 1.2 in the datapack-builder skill's workflow is "Extract financial statements." The skill belongs to the Investment Banking plugin of Anthropic's financial-services repository and produces Excel data packs. In this step Claude locates historical income statement data, extracts balance sheet snapshots at year-end or quarter-end, and finds the cash flow statement. Management projections are extracted if available. Claude also notes all page references for traceability.